`oauth2_jwt_bearer` credentials in a Claude Tag Bundle sign a JSON Web Token (JWT) and exchange it for an access token. `private_key` can be up to 65,536 bytes. `token_endpoint`, `issuer`, `audience`, `subject` and `scope` can be up to 4,096 bytes each. `jwt_lifetime_seconds` must be 1–3,600. Outside these limits, the Claude Tag API (beta, Claude Enterprise organizations only) returns `400` with no error code. This Python request uses the longest lifetime:

```python
from pathlib import Path
import anthropic

client = anthropic.Anthropic()

credential = client.beta.organization.claude_tag.bundles.credentials.create(
    "capp_011CZkZjLP1cWxj5EtMmdgbq",
    display_name="Customer records",
    allowed_hosts=["crm.example.com"],
    auth={
        "type": "oauth2_jwt_bearer",
        "private_key": Path("private-key.pem").read_text(),
        "token_endpoint": "https://login.example.com/oauth2/token",
        "issuer": "crm-client",
        "audience": "https://login.example.com",
        "jwt_lifetime_seconds": 3600,
    },
)
```